# Counting Calls: A Travel-Rebooking Agent on the Claude API

A rebooking agent built on the Claude API handles cancelled flights. Each model call pays its own time to first token, so the team lists the steps of a typical task and asks which ones require a model call.

| Step | Change |
|---|---|
| Load the booking and the flight status | Prefetch |
| Fetch eight alternative flights, one ID at a time | Accept several IDs |
| Convert times and add up fare differences | Move to application code |
| Check seats on every candidate flight | Programmatic tool calling |

**Prefetch.** Every task opens with the same two lookups, so the application runs them before the first model call and places the results in the first user turn. The remaining calls carry more input tokens as a result, and the first call may think before it outputs anything. The team measures the typical wait and the slow tail, and also time to first visible output, since a traveler is watching the screen.

**Several IDs.** One tool call now returns all eight flights. Bigger pages would work the same way for a list. The price is more input tokens and faster context growth, which the team weighs against the calls saved.

**Application code.** Format conversion, arithmetic and lookups by key need no model call.

**Programmatic tool calling.** The seat checks need no reasoning between them, so the model writes one script that makes them all and is not sampled again until the script finishes. The feature has a fixed overhead. It would gain little on a few small calls, or where each call depends on reading the previous result.